A developer building a quiz app for a training company wants the person running the Zoom meeting to see the start button while everyone else sees only the questions. He also wants to greet each player by name.

`zoomSdk.getUserContext()` in the Zoom Apps SDK (`@zoom/appssdk`) returns what he needs, an object with `screenName`, `role`, `participantId` and `status`. The API reference in the Zoom plugin for Claude gives the possible values:

```javascript
const user = await zoomSdk.getUserContext();
// { screenName, role, participantId, status }
// role: 'host' | 'coHost' | 'attendee' | 'panelist'
// status: 'authorized' | 'authenticated' | 'unauthenticated'
```

There are four roles and three statuses. He compares `user.role` with `'host'` or `'coHost'` to decide who gets the start button, and uses `user.screenName` for the greeting. The spelling `'coHost'` has a capital H.